**Reply to a teammate: why adding `model` broke the monthly report**

You asked why your request to the cost endpoint of the Usage and Cost Analytics API started returning `400` after a one-line change. Grouping by project is a beta feature (header `analytics-usage-cost-2026-08-24`), and it has limits that depend on what else is in `group_by[]`.

Your original request covered 31 days and left `time_bucket_width` unset:

```
group_by[]=claude_project_id
group_by[]=cost_type
```

That was valid. Only some dimensions count as "another dimension": everything except `claude_project_id`, project tags, `cost_type` and `token_type`. With none of those others and a width of `1d` or no width, the longest range is 31 days.

Then you added this line:

```
group_by[]=model
```

`model` is another dimension, and two rules now apply. The longest range falls from 31 days to 3 days. `ending_at`, the end of the range, also becomes required, just as it does whenever a grouped request sets `time_bucket_width`. The allowance of up to 5 project tags in `group_by[]` stays the same at the daily width.

Smaller buckets won't help. With `model` in the list, `1h` and `1m` aren't supported at all. Without it, `1h` allows up to 3 days and `1m` up to 6 hours, each with at most 1 project tag.

You have two ways forward. You can keep both groupings and request the month in ranges of 3 days or less, each with `ending_at`. If you care about only a few projects, you can remove `group_by[]=claude_project_id` and name them with `claude_project_ids[]` instead, because these limits don't cover a request that only filters by project or project tag. In that case the report no longer has one row for each project.